**Is clearing an attestation a safe reset? I thought I could just attest again afterward.**

It is not a harmless reset. On the Security posture page in claude.ai, clearing an attestation deletes the comment attached to it, and that includes a comment you are unable to see. The deletion cannot be reversed.

There are two further costs. If the attestation is still in effect, clearing ends it. And your assumption about attesting again does not always hold: after a clear, the page does not in every case offer a way to attest on that control again. Weigh all three consequences before you confirm.